**`bash_code_execution_tool_result` carrying an error**

`bash_code_execution_tool_result` is the response block that answers a Bash call made with the Claude API code execution tool. When the tool call errors, the block's `content` holds an error object in place of command output:

```json
{
  "type": "bash_code_execution_tool_result",
  "tool_use_id": "srvtoolu_01VfmxgZ46TiHbmXgy928hQR",
  "content": {
    "type": "bash_code_execution_tool_result_error",
    "error_code": "unavailable"
  }
}
```

Here `unavailable` says the tool is temporarily unavailable. In the same field, `too_many_requests` indicates that the rate limit for tool usage was exceeded, and `invalid_tool_input` indicates invalid parameters.